Chat, Claude Code, and apps built with the Claude API are all places where Claude can work with an API of yours. What enables this is a connection between Claude and the API, and that connection is provided by an MCP server. MCP is short for Model Context Protocol, an open-source standard. Once the server links the two, the API is available to Claude in each of those three settings.